Marcus runs observability for a platform team, and every Claude Code session in his group has OpenTelemetry tracing switched on. Developers kept asking him to turn tracing off for their sessions so that they could use Code Mode, and he did not want to lose the traces.

Claude Code 2.1.333 (November 30, 2026) removed that trade-off. The release made Code Mode available in sessions that have OpenTelemetry tracing on. It also gave each tool call made by Code Mode's code its own spans, so those calls show up individually in the trace. Marcus leaves tracing enabled, asks developers to confirm with `claude --version` that they are on 2.1.333 or later, and looks for the per-call spans.